Moving a no-thinking Messages API workload between clouds does not lift the effort cap that three Claude models place on it. Whether requests run on Microsoft Foundry, Google Cloud, Claude Platform on AWS, Amazon Bedrock or the Claude API, effort has to be `high` or lower for these models to skip up-front reasoning. Within that cap, `thinking.type` is `between_tools` for Claude Sonnet 5.5 and `disabled` for both Claude Haiku 5.5 and Claude Opus 5.